**Q: We've set `use_azure_ad: true` for Microsoft Foundry. What has to happen on the Azure side so the Claude apps gateway finds an identity? We run AKS, plus one App Service test instance.**

The setup for a `foundry` upstream depends on the host.

On AKS with workload identity, federate a User-Assigned Managed Identity with the cluster's OIDC issuer and bind it to the gateway's service account. `use_azure_ad: true` then picks it up via `WorkloadIdentityCredential`.

On App Service, and equally on ACI, enable a managed identity on the resource. System-assigned and user-assigned both work, and `use_azure_ad: true` picks it up.

In each case, that identity also needs the `Foundry User` or `Cognitive Services User` role on the Microsoft Foundry resource.